**Mixing async tools with calls made from code execution**

An async tool loop on the Claude Messages API has to separate calls that may stay running from calls that may not. With programmatic tool calling, Claude's code can call a tool, and that call needs a final result because it can't be async. A late result for some other call is still welcome in that message. To recognize these calls, inspect the `tool_use` block: its `caller` field names code execution.